`SetEvent` on `IMeetingChatController` registers the object that will receive chat events in Zoom's Windows Meeting SDK. In the chat example from the partner-built Zoom plugin in Anthropic's knowledge-work-plugins repository, that object is a `MeetingChatEventListener`, a class the example defines by implementing the `IMeetingChatCtrlEvent` interface. `SetEvent` returns an `SDKError`. The example compares the value with `SDKERR_SUCCESS`, and on any other result it prints the error and returns.

```cpp
g_chatListener = new MeetingChatEventListener();
SDKError err = g_chatController->SetEvent(g_chatListener);
if (err != SDKERR_SUCCESS) {
    std::cerr << "Failed to set chat event listener: " << err << std::endl;
    return;
}
```